**The pause and resume cycle for a flagged agent**

In Claude Managed Agents, an administrator can stop an agent that risk detection has flagged and keep it stopped while a fix goes in. The control for this, **Pause agent**, sits on the page that holds the agent's findings, the reports of what the agent did. That page is reached from the email through **Review flagged agent**, or by selecting the risk on the **Risk detection** page, and it organizes findings by session.

The cycle begins with a click on **Pause agent** and a confirmation. The repair happens while the agent is paused, and it covers both the fix itself and the update of existing sessions. The administrator may make the fix by hand through **Open agent**. Alternatively, the **Fix with Claude Code** area offers a prompt, which **Show full prompt** displays for reading and **Open in** sends to Claude Code.

The cycle closes with two clicks: **Resume**, followed by **Resume agent** to confirm. From that point the agent accepts new sessions. A session that had been stopped carries on when its next message arrives.

Resuming doesn't guarantee that the agent stays active. If automatic pause is switched on, the following risk detection check can put the agent back into a paused state.